Debugging a long agent session sometimes means finding out what disappeared from the prompt on a given request. With context editing on the Claude API (beta, enabled by `context-management-2025-06-27`), clearing happens on the server, and the client's stored history stays unmodified. The returned message carries the answer: an array with one object per applied edit, each labeled by its `type`, such as `clear_thinking_20251015` or `clear_tool_uses_20250919`, and accompanied by figures for cleared content and cleared input tokens. That array is `applied_edits`, nested in the response's `context_management` field.